People doing non-technical knowledge work can hand Claude a task and have it finish the job autonomously, working with the files stored locally on their machine once they grant access. The Anthropic product that provides these agentic capabilities is Claude Cowork, and Anthropic summarizes it this way: "Give Claude access to your local files and let it complete tasks autonomously."